A technical recruiter is rewriting job descriptions for next year. He currently hires separately for server-side, interface and data specialists, and he has heard that some large employers intend to merge such jobs.

Mercado Libre, the Latin American e-commerce and financial technology company, stated such a plan in Anthropic's case study on its use of Claude Code. It planned to fold its separate backend, frontend and database roles into a single builder role, with agents filling the gaps. The case study pairs this with a near-term goal: for 90% of Mercado Libre's coding to run autonomously, including the full pull-request review process, the step in which proposed code changes are checked before merging. Both were intentions at the time of the case study, so the recruiter should treat them as a goal and a plan, not as finished results.